Every month Hiroshi, an engineering director, has to tell finance how much each repository spent on Claude's reviews of its code. His company has two GitHub organizations, and he has been assembling the numbers by hand.

Code Review can export them. The Claude Code 2.1.323 release (November 12, 2026) added a Download CSV button to Code Review admin settings. It exports review costs per repository by month, week or day, and the export can cover one repository, one GitHub organization or all of them.

For the finance report, Hiroshi opens Code Review admin settings, uses Download CSV and exports all repositories by month. When one team's costs jump, he exports that single repository by day to see when the rise happened.